What remains unknown, which specific question the trial will answer, and why nobody has studied it adequately are the three points Claude addresses in a protocol's evidence gap paragraph. Before that, a clinical problem paragraph sets out how common the disease is (epidemiology, prevalence, incidence), how it is treated today, and where those treatments fall short in efficacy, safety or access. Both paragraphs belong to the Study Rationale defined by the clinical-trial-protocol skill in the anthropics/healthcare repository.